Removing a customer-managed encryption key (CMEK) registration fails on Claude Platform on AWS as long as a workspace relies on that key. Once none does, an IAM policy that denies only the `Create*`, `Update*`, and `Delete*` wildcards will not prevent the removal, and it will not prevent new registrations either. The actions involved, `DisableKey` and `RegisterKey`, fall outside those patterns. Shutting off all writes under `/v1/organizations/external_keys` takes a deny on three names: `RegisterKey`, `UpdateKey`, and `DisableKey`.